At startup, the self-hosted Agent Proxy for Claude Code takes its configuration from environment variables. It must be told where the interception certificate authority (CA) is kept as a PEM file, because that path has no default: put it in `SELF_HOSTED_AGENT_PROXY_CA_FILE`. The location of the Agent Proxy key is different. Unless you choose another file, `claude self-hosted-agent-proxy run` uses `/etc/agent-proxy/agent-proxy-key`, and the variable that changes this location is `SELF_HOSTED_AGENT_PROXY_KEY_FILE`.

```bash
# Required; the key path can stay at its default
export SELF_HOSTED_AGENT_PROXY_CA_FILE=/path/to/interception-ca.pem
```